**Troubleshooting: an action runs in the email-agent demo but the expected component is not shown**

This entry applies to the UI State and Components System of the email-agent demo in anthropics/claude-agent-sdk-demos, written in TypeScript with a React frontend. Three files refer to each other by string identifiers, so compare them in turn.

**Check what the action returns.** An action handler renders a component by including a `components` array in its `ActionResult`:

```typescript
return {
  success: true,
  message: `Added "${params.name}"`,
  components: [{
    instanceId: `comp_${Date.now()}`,
    componentId: 'my_component',
    stateId
  }]
};
```

**Check the registration.** Open `client/components/custom/ComponentRegistry.ts`. The component should be imported there and listed in the `componentRegistry` object under a string key. In the working setup, that key is the same string as `componentId`:

```typescript
import { MyComponent } from './MyComponent';

const componentRegistry = {
  'my_component': MyComponent,
  'task_board': TaskBoard,
};
```

**Check the state identifier.** The UI state template, which defines the data and its initial value, is a file such as `my-state.ts` in `agent/custom_scripts/ui-states/`. It imports `UIStateTemplate` from `'../types'` and exports a `config` with four fields. In the working setup, the handler's `stateId` holds the same value as the template's `id`:

```typescript
export const config: UIStateTemplate<MyState> = {
  id: 'my_state',
  name: 'My State',
  description: 'Description of what this state represents',
  initialState: { items: [], count: 0 }
};
```

**Check the connection.** If the identifiers agree, look at the transport. The React frontend, which holds the Component Renderer and the Component Registry, talks to the backend over WebSocket. The backend's WebSocketHandler is the part that broadcasts state updates and components, so confirm that this connection is up.